A measured latency search is a method for weighing many latency changes to a Claude API workload against each other. It rests on three preconditions. The project must have an eval that covers the workload in question, the developer must actually want many changes compared, and a budget for measuring must be approved or close to approval. When any one of the three is missing, the search is the wrong tool, and the fitting approach is to try one change at a time.